**Reference: tools in the Harvest plugin for Claude, compared by verb**

The Claude marketplace listing for the Harvest plugin names 24 tools. Each name begins with a verb, and sorting by that verb shows how the tools are spread across time, invoices, expenses, projects, tasks, clients, users and the account.

| Verb | Count | Tools |
|---|---|---|
| list | 9 | `list_clients`, `list_expense_categories`, `list_expenses`, `list_invoices`, `list_project_assignments`, `list_projects`, `list_tasks`, `list_time_entries`, `list_users` |
| get | 6 | `get_account_settings`, `get_expense`, `get_invoice`, `get_project_budget`, `get_running_timer`, `get_time_report` |
| create | 6 | `create_client`, `create_expense`, `create_invoice`, `create_invoice_from_tracked_time`, `create_project`, `create_task` |
| add | 1 | `add_task_to_project` |
| assign | 1 | `assign_user_to_project` |
| delete | 1 | `delete_time_entry` |

Several comparisons follow from the table. Invoices have two creation tools, `create_invoice` and `create_invoice_from_tracked_time`, while expenses have one, `create_expense`. Invoices and expenses each appear under both get and list, and expenses add a second list tool, `list_expense_categories`.

Time tracking is represented by `get_running_timer`, `get_time_report`, `list_time_entries` and `delete_time_entry`; the last of these is the only tool in the list whose name begins with delete. Projects and tasks form the largest group, with eight tools: `create_project`, `create_task`, `add_task_to_project`, `assign_user_to_project`, `get_project_budget`, `list_projects`, `list_tasks` and `list_project_assignments`. Clients appear under create and list, through `create_client` and `list_clients`, whereas users are listed with `list_users` and the account is covered by `get_account_settings`.